**Worked example: an error spike during a deploy**

This hypothetical scenario applies the fictional policy in `examples/run1-webshop/ONCALL.md` from Anthropic's anthropics/oncall-kit repository. That policy lists, for each signal, a threshold, a sustain time and an exemption. For checkout error rate it pages above 2% sustained for more than 5 min, except inside a posted deploy window.

Suppose the release bot posts a start for the checkout service in #releases, the channel behind the `deploys` binding. A deploy window is now open. It stays open until the finish post, or for 30 min if no finish comes, in which case the deploy is assumed stuck and treated as its own incident.

The error rate rises to 3% and holds for 8 min. Outside a window this would page. Inside one, the exemption calls for logging and watching. The exemption has a ceiling, though: the policy pages anyway at > 5% or > 15 min. If the 3% rate runs past 15 min, a page goes out. Had the case been ambiguous, CLAUDE.md rule 3 would tilt it toward paging on the page tier and toward the log on the log tier, where findings are appended to `lessons.md` for the morning log.

Next, someone acks the pager but the thread stays silent for 30 min while errors continue. The policy allows exactly one in-thread nudge naming the signal that is still firing, and forbids a re-page. If the rate later clears and then climbs again, that is a fresh paging decision. Both partial states are recorded in `paging-log.md`.

Other signals in the example have different exemptions: card declines post to the existing thread when the processor's status feed already declares an incident, and webhook queue age is exempt during the nightly import window, 02:00–03:00 UTC.